# Annotated Implementation: Canonical Leaf JSON in TypeScript

The function below turns an Activity Feed event into the JSON part of a leaf entry for the Access Transparency transparency log (beta). It lists keys in sorted order and emits no whitespace.

```ts
function leafJson(e: any): string {
  const up = e.user_profile_id;
  if (up != null && typeof up !== "string") throw new Error("reject event");
  const a = e.actor, r = e.resource_details;
  return JSON.stringify({
    accessed_at: e.accessed_at ?? null,
    accessor_department: e.accessor_department ?? null,
    actor: a == null ? null : { email_address: null, type: a.type ?? null },
    created_at: e.created_at ?? null,
    id: e.id ?? null,
    organization_id: e.organization_id ?? null,
    organization_uuid: e.organization_uuid ?? null,
    reason_code: e.reason_code ?? null,
    resource_details:
      r == null ? null : { id: r.id ?? null, parent: null, type: r.type ?? null },
    type: e.type ?? null,
    ...(typeof up === "string" ? { user_profile_id: up } : {}),
    workspace_id: e.workspace_id ?? null,
  });
}

const sample = '{"accessed_at":"2025-07-08T18:39:58Z","accessor_department":"Trust & Safety","actor":{"email_address":null,"type":"anthropic_actor"},"created_at":"2025-07-08T18:40:00Z","id":"activity_01GPXmAhizavrUuoXNn3tzeA","organization_id":"org_015gtSHLz269eTwgrH8NX5yk","organization_uuid":"25f6429a-3293-49bf-afed-cb312911554b","reason_code":"safety_review","resource_details":{"id":"msg_01HXAMPLE12345678","parent":null,"type":"message"},"type":"anthropic_access","workspace_id":"wrkspc_01PaGUP2rbg1XDh7Z9W1CEpd"}';
```

**Field selection.** Naming each key drops served extras such as `workspace_uuid` and `transparency_log_leaf_index`. Strings pass through untouched, escaping must stay minimal, and no number ever reaches the leaf.

**Nested objects.** `actor` and `resource_details` get only their fixed keys, with `email_address` and `parent` always `null`. A missing or `null` object collapses to a single `null`, which is common for `resource_details` on access events.

**The optional field.** The `typeof` test admits any string, including `""`. A value that is neither a string nor `null` causes the event to be rejected.

**Checking the output.** `leafJson(JSON.parse(sample))` should equal `sample`. Prepend the version byte to form the entry, compute `SHA-256(0x00 || entry)`, and compare the base64 result:

| Input | Version | Leaf hash |
| --- | --- | --- |
| `sample` | `0x01` | `6ro7vTcFq+sYDZiiGvZaFetUIoMSLig3DGDrCKK1HFU=` |
| `sample` | `0x02` | `1iKC1LbEakcNTfp8OwW4LtItQu4+/K/pzaDDLVIA5XE=` |
| `sample` plus `"user_profile_id":"uprof_01H7Z9W1CEpdPaGUP2rbg1XD"` (12 keys) | `0x02` | `onAlpkDfdXmHPvbffiTpHAgBacf/mJCzTfNDibDrYp4=` |